A translation agency wants to see Claude spend per customer engagement. A freelancer wires it up with the `ant` CLI that has sat on her machine for months, and the first attempt fails.

What she needs are the Usage and Cost Analytics API's reports by project and project tag. They are in beta, under the beta header `analytics-usage-cost-2026-08-24`.

Troubleshooting these reports begins with tooling: anyone who uses an SDK or the `ant` CLI should make sure that it is the latest version, so she updates first. If she then sees a `400` error, one possible cause is that the agency's organization doesn't have access to project tags. The support article "Track spend by cost code with project tags" (https://support.claude.com/en/articles/18251257-track-spend-by-cost-code-with-project-tags) explains who has access.